**When I type `/code-review` with nothing after it, what exactly gets reviewed? I figured it's always my whole branch.**

Not always. By default, Claude Code's `/code-review` covers two things: the commits on your branch that are ahead of your `origin` remote's default branch, and your uncommitted changes to tracked files. Three situations can change which commits are included: a branch stacked with Graphite or git-town, running Claude Opus 5 at `medium` or `high` effort, and a fork that has a remote named `upstream`. In those cases some commits may fall outside the review. When you want the whole branch covered, pass a target that names both branches:

```text
/code-review main...my-feature
```